# Pocket glossary: terms behind `stop_reason` in the Claude Messages API

**Stop reason.** The value of the `stop_reason` field, which says why Claude stopped generating. Nine values exist: `end_turn`, `max_tokens`, `stop_sequence`, `tool_use`, `pause_turn`, `refusal`, `model_context_window_exceeded`, `schema_enforcement_failed`, and `server_timeout`, which is in beta.

**Error.** A failure to process the request. Errors are separate from stop reasons, since `stop_reason` belongs to every successful response.

**Stop sequence.** A custom string supplied in the request's `stop_sequences`. If Claude emits one, `stop_reason` is `"stop_sequence"`, and the response's own `stop_sequence` field identifies the one that fired.

**Refusal.** A response in which Claude declined to respond, marked `"refusal"`. Read `stop_details`, then retry the request on a fallback model.

**Paused turn.** The state reported as `"pause_turn"`. A server-tool loop is limited in how many iterations it can run, and this value appears when the loop reaches that limit. Claude continues once the assistant content is sent back.

**Full context window.** The condition behind `"model_context_window_exceeded"`: the response filled the model's context window, so it should be handled as truncated.

**Server timeout (beta).** The API ended a request that had Resumable Messages enabled, at or before its server timeout, and reported `"server_timeout"`. This output also counts as truncated. The turn can be resumed if `stop_details.resumption` has the type `available`.

**Resumable Messages (beta).** A feature that lets one turn span several requests. A request that enables it follows the Resumable Messages procedure in place of the handling above for `refusal`, `pause_turn` and `model_context_window_exceeded`, and likewise for `max_tokens` and `tool_use`.